**Q: I'm the lawyer who has to review these redraft memos from the regulatory-legal plugin. What will the reviewer note tell me?**

A: In the memo produced by `/regulatory-legal:policy-redraft`, part of Anthropic's claude-for-legal repository, the reviewer note covers five items. **Sources** says whether the CourtListener research connector verified the cites, or whether it wasn't connected and they come from training knowledge and need verifying. **Read** lists which policy sections were reviewed and what wasn't read. **Flagged for your judgment** counts the items marked `[review]` inline, or says none. **Currency** states whether the rule's status was verified, against what and when, or is unverified. **Before relying** lists the steps to complete first, such as confirming the policy version and getting the policy owner's review.